Someone on an esports forum shares an MCP (Model Context Protocol) server for match statistics. A tournament organizer's developer thinks about hooking all its tools into a Claude Managed Agents (beta) agent, wrapped as custom tools by the worker in her self-hosted sandbox.

She should not do that with a server from an unknown author. Wrap only servers you operate or trust. A wrapped tool's name, description and results all enter the model's context as untrusted input. That text can influence how the agent uses its other tools, including `bash`, which runs on the worker host.

With a trusted server, declare only the tools the agent is meant to use:

```python
wanted = {"get_match", "list_teams"}
chosen = [tool for tool in listed.tools if tool.name in wanted]
```

In this Python filter, `listed` is the result of `mcp_session.list_tools()`. Custom tools default to `always_allow`, so add a `permission_policy` to each one.